A worker is a process that polls a Claude Managed Agents environment for work, and a self-hosted Claude Managed Agents server doesn't require one to start a session. Without a worker, the session starts and then stalls, with no error, at the first call that needs one. Keep a worker polling each environment. MCP tools and web tools don't need a worker.